**Q: What came of Maieutic once the hackathon was over, and what did its creator take from the week?**

After the Built with Opus 4.7 hackathon ended, researchers at the University of Houston reached out to Paula Vásquez-Henríquez about co-authoring a paper. As of Anthropic's June 15, 2026 article on the winners, she was putting her prize credits toward further development of Maieutic, her IDE for programming students. She said the week showed her that the gap between understanding a problem and shipping a tool for it has collapsed. Her advice to other builders was "Think before you build." She herself spent two days on the design spec and technical spec before writing any code.